**Q: Security review wants a short list. How do we stop agent-run code from okaying its own custom tool call in Claude Managed Agents?**

There are two defenses, in order of preference. A custom tool is one that your client executes, and a call whose `evaluated_permission` is `ask` waits for a `user.tool_confirmation` event. A script can send that event itself if it has usable credentials.

1. **Remove access.** Keep API keys, Claude API access tokens and a self-hosted worker's cloud credentials out of the script's reach.
2. **Keep your own record.** When the first defense isn't possible, have your client record the user's answer before sending it to the session. Then run an `ask` call only if that record allows it.

With the second defense, an allow that appears in the session without a matching record of yours never starts the tool.